Finance analysts and consultants, along with many other professionals, are the people whose most important workflows Anthropic said Claude was now "purpose-built" for. The company credited that change to new improvements, giving as examples the Claude Opus 4.6 model, Cowork, Claude for Excel and Claude for PowerPoint. The claim appeared in Anthropic's description of an on-demand webinar called "How to transform work with Claude for Excel and Claude for PowerPoint."